A bike rental assistant lets Claude check dock availability and reserve a bike. Its developer keeps fixing two kinds of bugs: a reservation function that receives a badly typed input, and home-made plumbing that runs each function and passes the result back into the conversation.

Both problems match the tool helpers that Anthropic released in beta on September 17, 2025, for the Python SDK and the TypeScript SDK. A tool is a function that Claude can call, and the helpers were built to simplify creating and executing tools. They brought two pieces. Type-safe input validation checked the inputs to a tool, which addresses the badly typed reservations. A tool runner handled tools automatically in conversations, which replaces the custom plumbing. That launch named only Python and TypeScript, so the developer would define the bike tools with the helpers in one of those two SDKs.